`response.usage` is the measurement channel for Claude API cost work when the usage and cost reports are unavailable. An application that does not log it should start, and that change is classed as a free win, meaning it does not lower output quality. Every later cost change can then be measured from the logs. The runner script of a minimal eval depends on the same data: it records `response.usage` along with each output and reports cost per task.